Refunds for jammed machines at a laundromat chain are meant to flow like this: the Claude agent calls its one refund tool, the call pauses, and a manager approves it. Before launch, the developer adds Anthropic's full "Payments, account numbers, and financial records" block to the system prompt.

That combination creates a dead end. The manager sees a request only when Claude calls the tool, and the block tells Claude not to call it, because it says "Never initiate, send or release a payment, withdrawal or transfer of money yourself."

There are two ways out. The developer can add a separate tool that only requests or queues the refund, leaving the block intact. Alternatively, the developer can leave out the sentences starting `Never initiate` and `Prepare the payment request` and have a manager approve each payment call. The block itself enforces nothing in either setup.